**Decision guide: can a workload use Managed Agents dreams?**

Dreams let Claude review past sessions of a Claude Managed Agents agent and produce a cleaned-up copy of its memory store. Four questions settle whether the feature is available for a given project.

**1. Is research preview status acceptable?** Dreams are in research preview, available on select models through the Managed Agents API on the Claude API.

**2. Is the intended model supported?** A dream can run on any of these thirteen:

- Claude Fable 5.2, Fable 5.1 and Fable 5
- Claude Opus 5.6, Opus 5.5, Opus 5, Opus 4.8 and Opus 4.7
- Claude Sonnet 5.6, Sonnet 5.5, Sonnet 5 and Sonnet 4.6
- Claude Haiku 5.5

**3. What is the zero data retention status?** Dreams are not eligible for zero data retention (ZDR). One exception exists: self-hosted Managed Agents under Legacy ZDR. Sessions are stateful resources, and their transcripts persist until you delete them.

**4. What is the HIPAA status?** Dreams are not eligible for HIPAA. Moving to another part of Managed Agents does not change the answer, because the ineligibility applies to all Managed Agents sub-features.

The ZDR and HIPAA terms above name three applicable endpoints: `/v1/agents`, `/v1/sessions` and `/v1/environments`. A project that accepts the preview status and these data handling terms, and that picks a model from the list, can request access at https://claude.com/form/claude-managed-agents.